Since his assistant signed up for updates from a calendar tool server an hour ago, Oren has seen nothing beyond the confirmation. He expected a message on some regular schedule and is searching for a setting that triggers one.

Notifications in the Model Context Protocol (MCP) are event-driven. The MCP server, the program that provides the tools, decides when to send them based on changes in its internal state. In protocol version 2026-07-28, after an MCP client subscribes with `subscriptions/listen` and `"toolsListChanged": true`, the server sends `notifications/tools/list_changed` when its available tools change, for example when a tool is added or modified.

A quiet hour is therefore consistent with a server whose tools stayed the same. Silence is not proof, though, because delivery is best effort. When Oren wants certainty, his client can send `tools/list` and read the current set directly.